`code_execution`, the Claude API's server-side tool for running code in a sandboxed container, opens up two kinds of action from one declaration. The first is `bash_code_execution`, which runs shell commands. The second is `text_editor_code_execution`, which creates, views and edits files. Claude gains access to both automatically once this entry is in the `tools` array:

```json
{
  "type": "code_execution_20260120",
  "name": "code_execution"
}
```